**I want a "branch from here" button on each chat message. As far as I know, forking in the Claude Agent SDK always copies the entire history. Is there a way around that?**

Copying everything is what happens when you give no cutoff, but `fork_session()` in the Python Claude Agent SDK (v0.1.51 or later) also accepts `up_to_message_id`. With it, the fork holds the original transcript up to and including that message. The value is a message UUID, which you get from the `uuid` field of the items that `get_session_messages()` returns:

```python
from claude_agent_sdk import fork_session, get_session_messages

messages = get_session_messages(source, directory=DEMO_DIR)
fork = fork_session(
    source,
    directory=DEMO_DIR,
    up_to_message_id=messages[i].uuid,
)
```

In this snippet `source` is the session ID, `DEMO_DIR` is the project directory, and `i` is the position of the message that the user clicked.